**Where a call cost of $0.0020 comes from**

About $0.0020 is the total for an illustrative call that used 780 input tokens and 41 output tokens. The input side contributes $0.0016, which is 780 tokens at $2 per million. The output side adds $0.0004, which is 41 tokens at $10 per million. Those two rates are the ones listed for Claude Sonnet 5 in August 2026, so the total holds for that model at that date's prices.